**We run Claude Code through Google Cloud's Agent Platform. I set `ENABLE_TOOL_SEARCH=true` and all MCP tools still load at once. What did I miss?**

Check the model generation. On Google Cloud's Agent Platform, Claude Code enables tool search, the on-demand loading of deferred MCP tool definitions, by default for Claude Opus 4.5, Sonnet 4.5, Haiku 4.5, and later. For those models it behaves as it does on the Anthropic API.

Earlier Agent Platform models are different. Their serving stacks reject the beta header that tool search requires, so Claude Code loads every MCP tool upfront, and `ENABLE_TOOL_SEARCH=true` has no power to change that. To get deferral on this platform, use Opus 4.5, Sonnet 4.5, Haiku 4.5, or a later model.